A workflow run's two thread limits in Claude Managed Agents (beta) have different consequences. The concurrency limit is 64 threads working at once, which is today's figure and one the API doesn't promise. On reaching it, the run creates no further thread until one finishes. The lifetime limit is 1,000 threads, and a run that goes over the server's limit ends with `result.error.type: "thread_limit_error"`. A run's thread count might still pass 1,000, so the number is not a hard ceiling.